**Email or user ID for a Security posture allowlist?**

*We keep our other SIEM watchlists by email since they're easier to read. Fine to match `actor.email_address` for the people who manage attestations?*

Use `actor.user_id` instead. In a Compliance API Activity Feed activity, `actor.email_address` holds the address that the person had at the time the activity was recorded. If someone's address changes, their activities can carry a different address from the one on your list, and the match breaks. Keep `user_id` values in the list, and test against them in your rule on `org_security_control_attestation_updated` activities:

```sql
actor.type == "user_actor" AND actor.user_id IN allowed_user_ids
```

Here `allowed_user_ids` is your own list, not an Activity Feed field.